**From installed to running: enabling iMessage in Claude Code**

Seeing `Reconnected to plugin:imessage:imessage` means the MCP server behind Claude Code's iMessage channel has started. Getting there takes two steps after installing this research preview plugin on macOS. The session has to be restarted with the channel opted in, and the server then has to be reconnected so that it launches with Full Disk Access. The first step is a shell command run after quitting Claude Code:

```bash
claude --channels plugin:imessage@claude-plugins-official
```

The second is typed inside the new session:

```
/mcp reconnect plugin:imessage:imessage
```